To check the promotional credit for vulnerability scanning under the launch offer that ends December 31, 2026, a Claude Enterprise organization admin has a choice of two screens. The **Spend limit** area of Organization Settings > Claude Security displays the balance, and so does the **Services** area of Organization Settings > Usage. Either one shows the launch offer credits for Claude Security, which is in beta.